A customer-support bot falls back from Claude Opus 5.5 to Claude Sonnet 5.5, giving each model its own prompt. The developer treats the switch as a fresh start.

Preserved thinking disagrees. Its prefix check requires the conversation before a replayed `thinking` block, including `system` and `tools`, to be unchanged. Only three declared boundaries allow re-rendering: a new conversation, a user-invoked reset, and a request after compaction that sends no thinking blocks.

A model switch is not among them. A re-render that persists into later requests on the model that produced the blocks is a prefix break. A fixed prompt per model can be one too: observed 2026-12-16 on the Claude API in `"error"` mode, Opus 5.5 to Sonnet 5.5 and back returned a 400 on the return. Send the same `system` and `tools` to any two models where one checks the other's blocks.